`removed` and `import` blocks are the way to move a workspace from `anthropic_workspace` to `anthropic_beta_workspace` in the Anthropic Terraform provider (public beta). The old address gets a `removed` block that contains this setting:

```terraform
lifecycle { destroy = false }
```

The new address gets an `import` block. Before Terraform 1.7 the move is done with commands: run `terraform state rm` on the old address, then `terraform import` on the new one.